**Worked example: a monthly cost report, before and after `2026-10-21`**

An operations script combines three inputs: per-user costs and activity summaries from the Claude Enterprise Analytics API, and API keys and rate limits from the Admin API. The Python lines below read parsed JSON responses. On Claude API version `2023-06-01` they were:

```python
email = row["actor"]["email"]
activity = response["summaries"]
group = limit["group_type"]
is_default = key["workspace_id"] is None
```

On `2026-10-21`, none of those four fields is returned. The updated lines are:

```python
email = row["actor"]["email_address"]
activity = response["data"]
group = limit["group"]["type"]
is_default = key["scope"].get("workspace_id") == default_id
```

The first three edits are renames. Per-user usage and cost reports give the address as `actor.email_address`. Activity summaries arrive under `data`. Organization and workspace rate-limit lists, and the response to setting a workspace's limits, use `group.type`.

The fourth edit changes the logic. The old test was ambiguous, because `2023-06-01` returned a `null` `workspace_id` both for keys scoped to the default workspace and for keys scoped to the organization. The `scope` object, returned when keys are listed, retrieved or updated, separates the two. Any workspace key, the default workspace's included, has its real ID in `scope.workspace_id`, while an organization key shows `{"type": "organization"}` without a `workspace_id`. To get `default_id`, the script calls List Workspaces with `include_default=true` and uses the ID of the workspace named `"Default"`.

The script's request filters stay as written: the `workspace_id` filter on the API key list and the `group_type` query parameter on rate-limit lists are both unchanged.